**One repository needs its own settings**

Lucía's payments service needs different Claude Code settings from the rest of the company, and she has asked the platform team for a separate runner image just for it.

A committed file is enough. In Claude Code self-hosted environments (public beta on Team and Enterprise plans), each session starts with a user-level baseline seeded from the runner host's `~/.claude/`. A `.claude/settings.json` committed to the repository layers on top of that baseline, so Lucía adds the file to her service's repository.

Two limits apply. The layering happens only outside a project thread, and in a session with several repositories, at most one repository's file takes effect. She shouldn't assume that hers applies in a session that opens her service alongside other repositories.

Sessions also read `managed-settings.json` from the standard system path in the runner image, which is where the platform team places managed settings.